A scheduled script starts a Claude Managed Agents session to tidy a repository and then runs with no operator present. Its agent was created with the `auto` permission policy, so partway through, one of the tool calls may halt and wait for approval. The script's event loop is what answers such a pause. Approving everything with `allow` is never an acceptable way to keep the run moving. With nobody there to judge the call, the correct reply from the loop is `deny`.